**We get Claude through Amazon Bedrock, so I assumed Anthropic's terms don't apply to our Claude Code usage and we'd need some new contract. Is that right?**

No, on both points. Claude Code stays under Anthropic's standard terms whichever platform you reach it through. As for the contract, the commercial agreement you already have applies to your Claude Code usage. That is true for third-party (3P) access through Amazon Bedrock or Google Cloud's Agent Platform, and it is equally true for first-party (1P) access, meaning direct use of the Claude API. The one exception is when your company and Anthropic have mutually agreed on something different.